**Honestly, I'd rather just sign in through my browser and not think about tokens again. If I pick the browser login for the Denodo MCP Connector, I assume I'll have to refresh the token by hand afterward?**

You won't need to. The browser-based option in the Denodo MCP Connector, the extension that connects Claude Desktop to a Denodo MCP Server, is the OAuth Authorization Code flow. When you use it, a browser window opens for you to log in, and from then on the connector handles token refresh silently. This mode uses PKCE for public clients. It differs from the connector's OAuth bearer token mode, where you paste a static JWT yourself and automatic refresh is an optional addition through a refresh token grant.